The Helium 10 plugin for Claude, which gives users access to their Helium 10 data directly in Claude, has a plan requirement. Its Claude marketplace listing states: "Requires an active Helium 10 Diamond plan. Lower-tier accounts are not supported." Both conditions matter: the plan must be Diamond, and it must be active.